An engineer running a customer-support agent wants to replace the secret token for the tunnel that reaches the ticketing MCP server. His first idea is to tear the tunnel down and build a fresh one.

MCP tunnels on Claude Platform (research preview) offer a smaller step. The `setup init` command has a `--token-version` flag, a change-detection string with no default. Re-running the command with a new value triggers rotation of the tunnel token. The Helm chart and the Docker Compose example both pass `1` as the initial value, so a deployment that started from either one can rotate by changing the string, for example to `2`:

```bash
docker compose run --rm setup init --api-url "$API_URL" \
  --output dir:/path --token-version 2
```

He should keep the same `--output`, because the tunnel ID stored there is reused on re-runs.